To debug a real-estate listing translator, a C# developer has been dumping the text of every Claude call into a side log file and matching it against trace timestamps by eye. He wants the content in the traces themselves so that the side log can be deleted.

The Anthropic C# SDK has a content mode for its OpenTelemetry traces. Setting `ContentMode` to `OpenTelemetryContentMode.Content` when the client is created makes the SDK record content:

```csharp
using Anthropic;
using Anthropic.Core;   // OpenTelemetryContentMode

AnthropicClient client = new()
{
    OpenTelemetry = new() { Traces = new() { ContentMode = OpenTelemetryContentMode.Content } },
};
```

The setting is nested two levels deep on the client, under `OpenTelemetry` and then `Traces`. The spans still need somewhere to go: a tracer provider that adds `com.anthropic.sdk.csharp*` with `AddSource`, registered before the first call that should be traced.